A part that has no usage history still needs its volume addressed in a supplier quote request, so the lack of history is stated openly instead of the volume being dropped. Nor may the forecast be raised to win a lower price. Claude receives both instructions from `supplier-quote-request`, the skill in Anthropic's Claude for Manufacturing plugin that prepares RFQ (request for quote) packages for suppliers.